Querying 350+ data sources from a single Claude conversation, and then editing campaigns, posts and listings from that same chat, is what the Windsor.ai plugin is described as offering in its Claude marketplace listing. The plugin therefore covers two kinds of work: reading marketing and business data, and acting on it. Its page is found at claude.com/marketplace/plugins/windsor-ai-connector, where it can be added to Claude.